**Q: I'm new to Claude's turn-scoped reminders. If I leave fifty old `clear_at` messages in my transcript, am I paying input tokens for all fifty?**

No. On the Claude API, a `role: "system"` message in `messages` that carries `clear_at: "next_user_message"` is rendered for a single turn. After that it sits in the transcript in a cleared state and costs no input tokens.

Cleared doesn't mean gone, though. The message still belongs to the prompt prefix, the leading part of the request that prompt caching matches against, so keep resending it and don't prune it. The behavior requires the beta `mid-conversation-system-clear-at-2026-08-21` and a model and platform that support mid-conversation system messages, such as Claude Opus 5.6. Claude Sonnet 5 doesn't support them.